**Q: Prerequisites for the Project Artifact plugin? Do I need gh?**

The gh CLI is optional. What the Project Artifact plugin requires is the built-in Artifact tool, which needs a claude.ai login. The plugin uses that tool to publish its tabbed project status page to claude.ai.

For GitHub-based projects, gh is recommended. On software projects driven by pull requests, it is the channel through which the plugin pulls live PR status, CI check results, and unresolved review threads. In short, the Artifact tool and a claude.ai login are mandatory, while gh is a recommended addition when your project is on GitHub.